A `tool_result` block carries the outcome of one tool call back to Claude in the Claude API. When an assistant turn holds several `tool_use` blocks (parallel tool use), the application returns one `tool_result` for each of them, all together in the next user message. Each result identifies its call through `tool_use_id`. The rule is the same whether the calls ran concurrently, sequentially or in some combination.